**Q: We're planning a Zoom app and can't decide between the broad scopes and the fine-grained ones. How should we choose?**

The broad type is called Classic (for example `meeting:write:admin`) and the fine-grained type Granular (for example `meeting:write:meeting:admin`). The OAuth skill of the partner-built Zoom plugin in Anthropic's knowledge-work-plugins repository gives three reasons for each.

It advises Classic scopes when you need broad access, such as full meeting management, when you prefer simpler scope management, or when you are migrating a legacy app.

Granular scopes are its advice when you need only specific permissions, when you are implementing the principle of least privilege (requesting only the permissions the app needs), or when you are building a security-sensitive app.